**Decision guide: what to ask the Print.com connector for Claude**

Print.com BV's connector for Claude lets people work with the Print.com online-print platform by chatting with Claude. Three of its features deal with matters beyond the product's own settings: delivery, sharing and existing orders. The situation at hand decides which one to use.

**If the question is when the job could arrive, or what delivery costs,** ask for shipping estimates. The connector lists the available shipping options and gives a carrier, a service, a price and a delivery date for every one of them. With those four details in view, a user can weigh the price of an option against its date.

**If another person needs to see the configured product,** ask for a shareable link. The connector can produce a selector URL, which is a web address for a product as it has been configured. It is not a separate kind of link made for Claude, since the Print.com website uses the same one. Print.com names colleagues and customers as the people to pass it to.

**If the question is about something already ordered,** ask about orders. The connector answers questions on the details of an order and also on the user's order history at Print.com.

These requests can follow one another in a single conversation. A user might ask about a past order, check the shipping options for a product, and then request a selector URL to send to a colleague.